**Q: I practice in the US and barely think about moral rights. We're hiring a designer in Canada, and I figured a full IP assignment takes care of them. Does the claude-for-legal clause reviewer agree?**

It does not treat an assignment as settling the point. According to the `/ip-clause-review` skill in Anthropic's claude-for-legal repository (ip-legal plugin), EU member states, Canada and much of the civil-law world recognize moral rights, which it identifies as paternity and integrity. The skill says these rights may not be fully assignable or waivable. It describes US recognition as narrow, pointing to VARA, which covers visual art. When an agreement implicates moral rights, Claude is told to flag that in the memo's jurisdiction note for attorney review.